A veterinary clinic's triage chatbot runs on Claude Sonnet 5.5, and its developer has spent an hour looking for the request setting that lets Claude build on what it reasoned three turns ago. No such switch is needed. The behavior is called preserved thinking: it determines which thinking blocks from earlier turns the model can use when your code sends them back. For models that support it, preserved thinking is always on, both in the Messages API and in Managed Agents.

The developer's part is to return each assistant turn exactly as the API produced it. Usable blocks then stay in context and are billed as input.

Support is the thing to check. Only select Claude models have preserved thinking, and the list changes by platform. The Claude API lists nine models, for example, while Amazon Bedrock lists four.